**The subject checkbox in Claude Tag's gateway dialog**

**This gateway checks that each token's subject belongs to your organization** is a checkbox in the Claude Tag **Connect a gateway** dialog. Selecting it enables the **Run check and connect** button, which is disabled until then. A token's subject names one agent in one organization, and the checkbox is the admin's confirmation that the gateway, the service between Claude and internal systems, tests it. Tick it only when the gateway truly rejects every subject from outside your organization. Three methods count: an explicit list of subjects, a subject prefix match, or a check of the `tenant` claim.